While trying out a store-operations assistant for a bookstore, a developer types "yes, approved" under a proposed price change. Nothing happens, and she starts hunting for a bug.

If the assistant is the Claude for commerce merchant agent, this is the intended behavior: an approval typed in chat approves nothing. The agent's proposed writes are staged changes, shown as preview cards, and a staged change applies only after a person approves it outside the conversation. The approval mechanism depends on which implementation in the open-source blueprint is running:

| Path | How a person approves |
| --- | --- |
| Messages API | A button in the merchant portal |
| Claude Agent SDK | A confirmation prompt in the Agent SDK console |
| Claude Managed Agents | An always-ask permission policy on the apply tool |

On the Messages API path, she presses the portal button. The store's guardrails are checked again when the change is applied.